Marisol, a compliance analyst at an insurance broker, is building an inventory of the files employees have attached to Claude chats. Her first script downloads every file just to record its name and size, and it moves a lot of data she never opens.

The Claude Compliance API has an endpoint for this job. Get file metadata, `GET /v1/compliance/apps/chats/files/{claude_file_id}`, retrieves the metadata of a file referenced in chat messages without downloading the file content. Marisol can call it once per file ID and record fields such as `filename`, `mime_type` and `size_bytes` in her inventory. For the few files she does need to read, she calls the sibling `/content` endpoint, which is the one that downloads the bytes.